While writing a Python program that talks to tool servers, a bioinformatics student cannot work out where the classes for text blocks and tool results live, and she wonders whether another package needs installing. In the Python SDK for the Model Context Protocol (MCP), version 2.4.0 or higher as used by the client tutorial, the imports come from two places. The client pieces come from `mcp`, and the protocol's types come from `mcp_types`:

```python
from mcp import Client, MCPError, StdioServerParameters
from mcp_types import CallToolResult, EmbeddedResource, ImageContent, Implementation, TextContent, TextResourceContents
```

No extra install step is needed, because `mcp_types` is installed along with `mcp`. If she has already run `uv add mcp anthropic python-dotenv`, both import lines are available to her `client.py`.